An auction house's developer uploaded sample catalog PDFs for a lot-description generator last week. Today she belongs to both a staging and a production workspace on Claude Platform, and she has been signing out and back in to the Claude Console, hoping to land in the other one.

The Console has a control for this. Switching is done with the workspace picker in the sidebar, and the way to reach it is through a page that belongs to a workspace:

1. Open a workspace-level page, for example Files at `platform.claude.com/files`.
2. Use the workspace picker in the sidebar to choose staging or production.

If she is an organization user or developer, she has to be added explicitly to each workspace she works in. Organization admins automatically receive Workspace Admin access to all of them.